A toy manufacturer's developer is drafting an "edit collection" form for the firm's Claude Enterprise plugins. It has a name box, an access dropdown, and a blank dropdown entry meaning "no default."

Only the dropdown maps to the Plugins API. The marketplace update, `POST /v1/organizations/plugin_marketplaces/{marketplace_id}`, takes a single field, `default_installation_preference`, and that field is required. A marketplace's name is fixed for its lifetime. In Python, with a key holding `write:plugins`:

```python
client = anthropic.Anthropic()

marketplace = client.organization.plugin_marketplaces.update(
    "marketplace_01Lp8uM5qS1yG6tV3aW4kQ7r",
    default_installation_preference="available",
)
```

The blank entry has to go as well. The value cannot be returned to `null`: after an organization marketplace receives a default, it always has one, which matches the behavior in claude.ai. Later calls can write another value, such as `not_available`, but none can clear the setting.